**Why a credential refresh command may be skipped**

A credential refresh command configured for Claude Code on Amazon Bedrock does not run if the current AWS credentials turn out to be usable. Claude Code verifies the expiry first, and it launches the `awsAuthRefresh` command only when that verification shows the credentials no longer work. Behind a proxy, the verification request follows your proxy configuration, respecting both `HTTPS_PROXY` and `NO_PROXY`. The request itself is an STS `GetCallerIdentity` call.